**Translating a JSON toolset entry to Terraform**

Moving a Model Context Protocol (MCP) toolset from JSON to Terraform changes its shape. In JSON, a Claude Managed Agents (beta) toolset is a flat entry marked `"type": "mcp_toolset"`. In Terraform that marker disappears, and the settings sit inside an object called `mcp_toolset`:

```hcl
tools = [
  {
    mcp_toolset = {
      mcp_server_name = "github"
      default_config  = { enabled = false }
      configs         = [{ name = "list_issues", enabled = true }]
    }
  },
]
```

The block above is the `tools` argument of an `anthropic_beta_agent` resource, which represents the agent.